**`type: "agent"` and `type: "self"` references (Claude Managed Agents)**

`{"type": "agent"}` and `{"type": "self"}` are two ways to refer to an agent inside the `multiagent` configuration of a Claude Managed Agents Create Agent request (`POST /v1/agents`, beta header value `managed-agents-2026-04-01`). The `agent` form takes an `id` of 1–128 characters and an optional `version`, which must be at least 1 and falls back to the latest version when omitted. The `self` form stands for the agent that owns the configuration, and the server resolves it to a concrete agent reference.

```json
[
  {"type": "agent", "id": "<agent-id>", "version": 3},
  {"type": "self"}
]
```